**How to enroll a Google Cloud project in Enterprise Frontier Safeguards and get ready for onboarding**

Enterprise Frontier Safeguards (EFS) stores retained Claude prompts and responses in a Cloud Storage bucket in your own project. It is in beta, which Google Cloud calls Preview. These steps are for platforms, meaning companies that serve Claude to their own end customers, on Claude Models on Google Cloud (Google managed). Start once your storage is active.

Enrollment has two sides, and Anthropic's comes first.

1. Sign in to the Verification Portal and open **Enterprise Frontier Safeguards** under **Programs**.
2. Find the list headed **Google Cloud projects** and turn on the project that calls Claude. A missing project is a question for your Anthropic account team.
3. Ask the same account team to have Google enroll the project in EFS.
4. Wait for the team's confirmation. Then turn on the `aiplatform.googleapis.com` service and enable each Claude model you plan to use in Model Garden.
5. Let 15 minutes pass before sending any request.

The project is the thing you enroll, and it also marks the boundary. On Claude Platform, a workspace keeps EFS traffic apart from other traffic. On Google Cloud, the Google Cloud project does that job, so keep the difference in mind when you read EFS pages written for Claude Platform.

One cleanup task remains before the first end customer. During storage setup you signed in to the `ant` CLI with an admin profile and exported `ANTHROPIC_AUTH_TOKEN`. Unset that variable and leave the admin profile:

```bash
unset ANTHROPIC_AUTH_TOKEN
```

After leaving the profile, sign in with the CLI to your default workspace, or use another credential for onboarding calls.